A developer who needs the binding rules for how the Model Context Protocol (MCP) works without sessions should read the current MCP specification and its changelog. The proposal behind the sessionless design records that design as accepted and has not been updated with later protocol changes. That proposal is SEP-2567, "Sessionless MCP via Explicit State Handles": type Standards Track, status Final, created 2026-03-11, PR #2567, written and sponsored by Peter Alexander.